A billing failure is an example of an error that can't be retried in Claude Managed Agents (beta). If such an error fails the agent's turn, the session goes idle with the same stop reason it uses when retries have run out, and that reason is `retries_exhausted`. Don't conclude from it that everything in the session has stopped. The agent may have started a workflow run (an execution of a program it wrote to run many agents), and that run might still be in progress.